Live translation, Claude's feature for two people talking in person through one phone, saves the finished conversation in the chats of the user whose phone was used. A participant who spoke on someone else's phone and wants a copy has to ask that person to share it. The feature is in beta on Pro, Max, and Ultra plans, in Claude for iOS (iPhone only) and Claude for Android.